A team runs a recipe and meal-planning chatbot on the Claude API and has decided not to send beta headers. Now and then they want to remind Claude to give quantities in grams.

Reminders that clear themselves after one turn depend on the beta header `mid-conversation-system-clear-at-2026-08-21`. Without it, the team sends a plain system message, meaning a `role: "system"` entry in `messages` placed after the newest user message, on a model that accepts those:

```json
{
  "role": "system",
  "content": "Give quantities in grams."
}
```

The message then stays where it is. It never clears, so each further reminder piles up with the earlier ones. Deleting old ones is no remedy on models with preserved thinking, such as Claude Sonnet 5.6, because deleting or rewording a system message makes the thinking after it invalid. Send one only when something has changed.